A volunteer maintains a wildlife charity's repository-housekeeping agent in Terraform and needs GitHub's delete tool switched off there.

With the Terraform provider, tool settings for a Model Context Protocol (MCP) server in Claude Managed Agents (beta, header `managed-agents-2026-04-01`) go in the `tools` argument of an `anthropic_beta_agent` resource, as an `mcp_toolset` object:

```hcl
tools = [
  {
    mcp_toolset = {
      mcp_server_name = "github"
      configs = [
        { name = "delete_repository", enabled = false },
      ]
    }
  },
]
```

The server's remaining tools stay enabled. Should the charity prefer to permit only named tools, the volunteer adds a `default_config` that disables everything and enables tools individually:

```hcl
mcp_toolset = {
  mcp_server_name = "github"
  default_config  = { enabled = false }
  configs = [
    { name = "get_issue", enabled = true },
  ]
}
```